**Decision guide: which model should advise your agent?**

Claude Managed Agents (beta, header `managed-agents-2026-04-01`) lets a session's primary thread consult an advisor, a model that gives strategic guidance in the middle of a turn. Typical uses are planning an approach, getting past an obstacle, and reviewing work before finishing. The setting is off by default. You turn it on in the agent's `multiagent` block with `"advisor": {"type": "enabled", "model": "..."}`, and those two fields are all it has, so the model is your one real choice. Advisor models are not available on Amazon Bedrock.

**Is the candidate capable enough?** It has to meet a minimum capability level, and it cannot be less capable than the agent's own model. Equal capability is allowed. The advisor tool's model compatibility table lists the valid pairs.

**What if you choose an invalid pair?** Saving the agent returns a 400 validation error, and so does creating a session. A third check runs at the start of every consultation. If the pair has stopped being valid by then, only that consultation fails, and the session carries on.

**Does your client need to read the advice?** Each advisor model sets its own policy, matching the result variants of the Messages API advisor tool.

| Advisor | What the client receives |
| --- | --- |
| Claude Opus 4.8 | Readable text |
| `claude-opus-5-6` | `[{"type": "redacted"}]` on every client surface |

With a redacting advisor, the agent still reads the full advice server-side. Some agent models pair only with redacted-result advisors, so a readable option may not exist for yours.

**Can you rely on today's policy?** No. It can change without any API change, so write the client to accept both `text` and `redacted` blocks. No choice of model exposes the advisor's thinking. Clients also can't send `redacted` blocks themselves: such an event gets a 400 validation error.